Download an invoice file and Download an invoice file (v2) are two separate rows in the Zoom Billing table of the Zoom plugin's granular scopes reference, kept in Anthropic's knowledge-work-plugins repository. Both rows name the same OAuth scope:

```
billing:read:download_invoice_file:master
```

The v2 endpoint therefore has no scope of its own, and neither endpoint is listed with an `:admin` variant.